**Troubleshooting: a `max_tokens: 0` cache keep-alive is rejected**

*Applies to Claude Fable 5.2, Claude Fable 5.1, Claude Mythos 5.2 and Claude Mythos 5.1 on the Claude API.*

**Symptom.** An application keeps its prompt cache entry alive during idle periods by repeating the last request with `max_tokens: 0` just ahead of the 5-minute expiry. Normally that call renews the timer and is charged as a cache read with zero output tokens. Here the API rejects it.

**Cause.** `max_tokens: 0` carries the same list of disallowed combinations as cache pre-warming. Look in the copied request for one of these three:

| Found in the request | What to do |
|---|---|
| `stream: true` | Send the keep-alive with `stream` off |
| Structured outputs (`output_config.format`) | Switch to the 1-hour TTL |
| The request is part of Message Batches | Switch to the 1-hour TTL |

Forced `tool_choice` and `thinking.type: "enabled"` are not candidates. On these four models they return 400 errors in any case, so a request that succeeded earlier could not have contained them.

**Fix for streaming.** Disable `stream` on the keep-alive only. Streaming is a transport option that sits outside the cached prefix, so the non-streaming call still matches the entry and nothing is lost.

**Fix for structured outputs and batches.** These requests cannot be reshaped into a valid keep-alive. To carry the cache across gaps of 5 to 60 minutes, give the entry a longer TTL (time to live) when it is written:

```json
"cache_control": {"type": "ephemeral", "ttl": "1h"}
```

This write costs 2× the base input price, compared with 1.25× for the default 5-minute TTL.